**Q: We normally reach our buckets through access point aliases. Can I put one in the S3 URI for a Managed Agents session on Bedrock, and can I mount the top of the bucket?**

Neither works. In the beta Claude Managed Agents Create Session request on Amazon Bedrock, both `s3_mount` (folder) and `s3_object` (single file) resources need a general purpose bucket, given by the bucket's name and not by an access point alias.

For an `s3_mount`, `s3_uri` has the form `s3://bucket/folder/` with one or more folder names, so a URI holding only the bucket doesn't fit. It can be up to 1024 characters, counted with any `{session_id}` template variable filled in with the session's ID.

```json
"s3_uri": "s3://example-bucket/projects/catalog/"
```